`MAX_WAIT_SECONDS` and `MAX_IDLE_SECONDS` are two independent limits in Anthropic's Python loop for async tools on the Claude Messages API. The first caps one hold, meaning the time that Claude's `wait` call stays unanswered. The second caps how long the loop continues after Claude ends its turn.

```python
MAX_WAIT_SECONDS = 600
MAX_IDLE_SECONDS = 1800
wait_tool = {"type": "wait_20261101", "name": "wait", "max_wait_seconds": MAX_WAIT_SECONDS}
```

The API tells Claude the `max_wait_seconds` value, but enforcing it is left to the application. Set `MAX_IDLE_SECONDS` to a value longer than your slowest tool takes.